**Turning off user, project and local settings in the Python Agent SDK**

A Python Agent SDK session that should ignore user, project, and local settings on disk gets that result from `ClaudeAgentOptions(setting_sources=[])`. Omitting the option is different from passing the empty list: unset, it loads every source, or just user and project when the `skills` option is also in use. The empty list doesn't remove managed configuration. Endpoint-managed policy still applies, and a session that authenticates with an organization credential on an eligible configuration still fetches server-managed settings.